**Q: Chatty question, sorry! I keep stopping my `/loop` task and setting it up again with the same prompt. I figured Claude Code's `/usage` would list each restart separately, but there's just one line. Did it lose the others?**

One line is expected. The Loops rows in the plan usage breakdown of `/usage` (Pro, Max, Ultra, Team, and Enterprise plans, Claude Code v2.1.242 or later) are identified by the task's prompt. When you stop a loop and re-create it with that prompt, Claude Code keeps it as a single row instead of adding another. That row reports how often the task fires, how many times it ran, its total and per-run tokens, and when it last ran.